**What Claude does when Stripe payout patterns look wrong**

Stripe payouts that fail to follow the expected pattern are a cue for Claude to ask a question: which type of Stripe account does the user have? The month-end-prep skill's settlements reference, in Anthropic's Small Business plugin, gives this instruction because of one possible explanation. Individual transfer payouts may appear odd for a user who operates a platform on Stripe Connect.